**How high must I set the budget to get a paused Managed Agents session moving?**

*It stopped with `budget_reached`. My plan is to nudge the limit, then send a "continue" message.*

Drop the message from the plan. In Claude Managed Agents (beta), `budget_reached` in the `stop_reason.type` of a `session.status_idle` event means the session's tracked list cost reached its budget, and no event you send resumes it, `user.message` included.

The budget change does the resuming. The new value has to be above the list cost the session has already consumed, so compare it with that consumed cost. Removing the budget also works. Either way, the work that the budget paused resumes automatically. Check your units when you pick the number: the budget amount is in cents, so "500" is $5.